**We're sketching a virtual event in Unreal with Zoom behind it. I figured the hosts would have to run things from somewhere outside the Unreal app, with Unreal only supplying the scenery. Is that the setup Claude's Zoom plugin describes?**

No. The partner-built Zoom plugin for Claude, found in Anthropic's knowledge-work-plugins repository, has an Unreal Meeting SDK skill whose virtual event experience scenario keeps host control inside Unreal: hosts manage sessions from an Unreal UI panel. Unreal does supply the setting, since the scene renders a branded environment. It also displays the attendees, because the Zoom Meeting SDK feeds participant media into surfaces in that scene.